# Questions and answers about the law-student study plan

The study-plan skill is part of the law-student plugin in Anthropic's claude-for-legal repository on GitHub. It builds a schedule for bar or exam preparation and adjusts it using a history of the sessions a student completes.

**Does following the plan mean I will pass?**
The skill makes no such promise. In its words, "The plan is a scaffold. The work is on you."

**Can it tell me what will be on the exam?**
No. The skill states that predicting the exam is outside what it does. Its cram mode, a compressed plan that favors high-yield topics over full coverage, draws on historical subject frequency. A topic being high-yield does not mean it is guaranteed to be tested.

**I already follow a commercial prep course. Does this replace its schedule?**
Replacing your prep course schedule is on the skill's list of things it does not do. Its plan can supplement the course. The skill's advice is to use one as primary and to avoid running two full curricula against each other.

**Does flashcard work count toward the plan?**
It can. `/law-student:flashcards` accepts `--session <n>`, and results from such a run land in the study plan.

**What about Socratic drilling and IRAC practice?**
Completed sessions of `/law-student:socratic-drill` and of `/law-student:irac-practice` also append to `session_history`, the list in `study-plan.yaml` where the plan keeps its record of finished sessions.